**On the last retry of a multi-round MCP tool call, where does the server find all the answers it collected?**

They come from two fields of that one request. In the final round of the Azure DevOps example in MCP SEP-2322 (Multi Round-Trip Requests, created 2026-02-03), the server behind `update_work_item` decodes `requestState`, the string it issued earlier and the client echoed, to recover the resolution. It reads `inputResponses` for the newest answer, the duplicate work item ID. With every required field in hand, it completes the call:

```json
{
  "jsonrpc": "2.0",
  "id": 3,
  "result": {
    "resultType": "complete",
    "content": [
      {
        "type": "text",
        "text": "Bug #4522 resolved as Duplicate of Bug #4301. State set to Resolved and duplicate link created."
      }
    ],
    "isError": false
  }
}
```

Authoritative requirements live in the current MCP specification.